`ant auth print-credentials` with `--access-token` supplies the token in the last of four steps that give an admin an `org:admin` token for a Claude Console organization. The steps alter environment variables, so use a shell reserved for administration.

```bash
ant profile list
unset ANTHROPIC_API_KEY
ant auth login --profile admin --admin
export ANTHROPIC_AUTH_TOKEN=$(ant auth print-credentials \
  --profile admin --access-token)
```

In the output of the first `ant` CLI command, an asterisk marks the active profile. Note its name, because the login makes `admin` the active profile and you will want to switch back.